In the frontend-design skill from anthropics/claude-plugins-official, the hero is described as the first thing viewers of a web design will see. The skill says to open it with the most characteristic thing in the subject's world, using whichever form is most appropriate: a headline, an image, an animation, a live demo, an interactive moment or another treatment. It singles out one pattern as the default treatment, namely a big number with a small label, supporting stats and a gradient accent, and says to use that only if it is truly the best option.